**Beta header `thinking-display-updates-2026-08-18`**

`thinking-display-updates-2026-08-18` is the beta header that enables thinking progress updates on Claude Platform. With it, a request can set the thinking `display` value to `"updates"`, and any `thinking` block that comes back with text is a progress update. The feature's status is beta. It is eligible for zero data retention (ZDR), although restrictions apply to Covered Models. In the Python SDK, the header value goes in the `betas` list of `client.beta.messages.create`:

```python
betas=["thinking-display-updates-2026-08-18"],
thinking={"type": "adaptive", "display": "updates"},
```